An event planner shares a Slack channel with a caterer who joined as a guest. She asks Claude to recall the venue preferences saved in the workspace's notes, and it can't. Later she sees that the caterer had Claude update the headcount in the channel's notes.

Both results follow from Claude Tag's **Channel only** value for **How should Claude work in channels with guests**, which applies where the **New** Claude Tag version answers. With a guest present, Claude's only memory is that channel's own notes, and it can neither read nor save workspace notes. It reads, repeats, and changes the channel's notes for anyone it answers, and that includes guests.

The planner should treat the channel's notes as visible to the caterer. For the workspace notes, she can ask Claude from a channel without guests.